A student named Tomás is writing a small Python desk-clock app and wants it to answer "What is the exact time, formatted as HH:MM:SS?" using a function of his own that reads the clock. He wants to see what a complete first request looks like.

With the Claude API's Python SDK, a request that offers Claude a tool builds the message list as usual and adds a `tools` argument:

```python
messages = []
messages.append({
    "role": "user",
    "content": "What is the exact time, formatted as HH:MM:SS?"
})

response = client.messages.create(
    model=model,
    max_tokens=1000,
    messages=messages,
    tools=[get_current_datetime_schema],
)
```

`get_current_datetime_schema` is the JSON schema that describes Tomás's time function. `model` holds the model name, `max_tokens` is set to 1000, and `messages` carries the user's question. The `tools` list is the part that makes his function available to Claude.